"Individual tasks" is the first of four levels on the AI maturity curve in Anthropic's guide "The AI Investment Firm". At this level, people prompt Claude on single tasks, with connectors that link it to their own tools. The guide gives one step for moving up to the next level, Team workflows: senior people write the team's methods down as skills.